The Video Client Runtime, as described in the Contact Center web reference of the Zoom plugin for Claude, runs through four steps. First the client is created. It is then initialized with an entry identifier, and metadata can be supplied at this point but is optional. The third step starts video, and the fourth handles two events, `video-start` and `video-end`.